**Q: I've run plenty of background jobs in other systems, so let me check my understanding. In Claude Managed Agents, once a long MCP call finishes in the background, the output is delivered to the agent itself, correct?**

Correct. When an MCP Task finishes, its result goes back to your agent. An MCP Task is the background job that an MCP server can use for a long call in Claude Managed Agents, and it can run for up to 24 hours. Until the result arrives, the agent continues its work and continues replying to your messages. Anthropic announced this behavior as part of a beta on December 9, 2026, and it is enabled by setting `async_tools` to `{"type": "enabled"}` when the session is created.